# Worked example: a session in Claude Code's auto mode

A developer puts Claude Code in Auto permission mode and asks for a bug fix in a web project. In this mode Claude works on its own, and before most actions execute, a separate classifier model reviews them for escalation beyond the request. The steps below show how typical actions are treated.

1. **Claude installs dependencies from the project's lock file.** The classifier counts this as everyday work and lets it through.
2. **Claude makes a read-only request.** This passes as well.
3. **Claude edits files locally in the project.** Local edits are allowed.
4. **Claude pushes to the repository's default branch.** Pushing to any branch of the repository being worked in is allowed, and that includes the default branch.

Some variations would get different treatment. Suppose the push went to another branch named `production` or `gh-pages`. A name like that marks the branch as a deploy target, so the general allowance does not apply and the classifier judges the push on its own terms.

Other variations belong to the kinds of action the classifier is designed to block. A force push is one. So are piping downloaded code straight into a shell, a production deploy or migration, sending sensitive data to an external endpoint, and irreversibly destroying files that existed before the session began.

These guardrails are still evolving, so the current block and allow lists in the Claude Code docs may differ from the examples here.